Whether an automatic check on a control passes or fails, a person can in most cases still record where the organization stands on that control in claude.ai Security posture. Most controls (recommended settings or practices) accept such a statement, even the automatic ones that are checked against a recommended value. The statement comes from a human and is separate from any check result. Security posture calls it an attestation.